**Worked example: scoring one HVAC criterion with hiring-screener**

The hiring-screener skill in Anthropic's small-business plugin tells Claude to score applicants only against the rubric, which consists of the skills, experience and requirements stated in the job post. Its fair-screening guidance illustrates a scored criterion this way:

```
Criterion: Commercial rooftop unit experience (weight 35)
Score: 3
Evidence: "Serviced 40+ rooftop package units across 6 retail sites,
          Carrier and Trane, 2021-2025" — Candidate 7, current role
```

The evidence line is required because, in the guidance's words, "A score with no quoted evidence is an impression, not a screen." The quote makes the ranking defensible to the owner, to a candidate who asks, and to anyone reviewing it later.

Wording can differ while the work stays the same. "Fixed AC units at stores" and "Managed HVAC asset lifecycle across a retail portfolio" may describe identical jobs, so Claude is told to read past presentation and score the work.

Suppose another applicant lists commercial work and never mentions rooftop units. The instruction is to mark that criterion with a dash and infer nothing. A guess like "Probably has rooftop experience since they worked commercial" is the kind the guidance says lets bias in, in both directions.

The application above is labeled "Candidate 7," and the skill strips names and other personal details before scoring. Employers remain visible, although they carry some signal, because a resume without the companies is unreadable. The judgment concerns the work done at each employer and ignores the brand.